**Video, individual video and screen share in Zoom RTMS compared**

Three kinds of visual data are easy to confuse in Zoom RTMS, and each has its own requirement. The comparison draws on the RTMS troubleshooting guide in the Zoom Plugin, a partner-built plugin for Claude in the anthropics/knowledge-work-plugins repository. The `media_type` named below is the bitmask in the handshake that selects which media the app receives.

| | Video | Individual video | Screen share |
|---|---|---|---|
| `media_type` must include | VIDEO (2) | VIDEO (2) | DESKSHARE (4) |
| Further requirement | H.264 above 5 fps | H.264 above 5 fps and a participant subscription | Requested separately from video |

**Video.** Frames can be missing because `media_type` is wrong, because no video is enabled, because the codec does not suit the frame rate, or because individual mode lacks a subscription. H.264 is `codec: 7` and is required whenever fps exceeds 5. A 25 fps HD request reads `video: { codec: 7, resolution: 2, fps: 25 }`, with resolution 2 standing for HD.

**Individual video.** The mode `VIDEO_SINGLE_INDIVIDUAL_STREAM` delivers one participant's stream and needs extra work. The app subscribes to the events `PARTICIPANT_VIDEO_ON` and `PARTICIPANT_VIDEO_OFF`, and it sends `VIDEO_SUBSCRIPTION_REQ` with a live `user_id`. A later request does not add a stream, because it replaces the previous participant's stream.

**Screen share.** RTMS keeps screen share apart from video, so an app can receive nothing from an active share if DESKSHARE is absent from its request. These values include it:

```javascript
media_type: 4   // Just screen share
media_type: 5   // Audio + screen share
media_type: 32  // All media
```